**Shell re-parsing and plugin settings in Claude Code**

Some fields in a Claude Code plugin are handed to a shell, which would parse any substituted user value a second time. The fields concerned are a shell-form hook's command, a monitor's command, and an MCP server's `headersHelper`. For that reason Claude Code doesn't fill in saved `userConfig` values there. A monitor command containing `${user_config.api_token}`, for example, produces an error instead of starting, and the same holds for any `${user_config.*}` reference in those three fields.